**If I hook Revealed up to Claude, what can I actually get out of it?**

Three kinds of information become available, according to Revealed's listing in the Claude marketplace. The first is your buying-group map. The second is the latest change signals, covering both your target accounts and the people in those accounts. The third is a set of next-best-action recommendations, which come ranked. All three can be pulled without leaving your workspace. Revealed is an account intelligence product for commercial teams selling into healthcare and life sciences, and what Claude can reach through the connector is limited to your own Revealed workspace and account book.